**Logs show a 404 before every single turn**

Request logs for one Claude conversation repeat a pattern: a small continue request, a 404 with `thread_not_found`, then an upload of the whole history. Because the 404 returns immediately after each replay, the cause is a conversation that the API cannot store as a message thread (beta). On default settings, Anthropic's SDK thread helper repeats this cycle each turn. To have it give up on threading at the second 404 and leave `thread` off from then on, create the helper with `continue_unthreaded`.